The FedRAMP Secure Configuration Guide is an Anthropic document for Claude for Government, the platform that delivers Claude through a FedRAMP High authorized environment. The guide is available through Anthropic's trust center. Agencies that are new to the platform can request access to Claude for Government at claude.com/solutions/government.